**Quick one: where's GitHub write access in a Claude Tag Bundle event, and what should I key on?**

Look in `github_access_changes` on the Activity Feed's `ccr_agent_proxy_profile_updated` event, which is recorded when a Bundle's repositories, instructions, or plugins change. Each GitHub organization whose access changed gets one item. Inside it, `repo_ids_added` and `repo_ids_removed` carry the GitHub IDs of repositories that gained or lost write access, while `repos_added` and `repos_removed` carry their names.

Key on the IDs, since a name can be out of date. Check `repos_truncated` too: `true` means a long list of write access changes was cut, so the item isn't complete. The Claude Tag API is in beta and available only to Claude Enterprise organizations.